Some organizations deploy Claude Desktop on third-party inference and push its settings by MDM or from a bootstrap server instead of using the Enterprise Admin Console. They can still connect Google's BigQuery MCP server, described in JSON with `"transport": "http"` and an `oauth` object carrying the ID and secret of their Google Desktop-app OAuth client.

```json
{
  "name": "BigQuery",
  "transport": "http",
  "url": "https://bigquery.googleapis.com/mcp",
  "oauth": {
    "clientId": "CLIENT_ID.apps.googleusercontent.com",
    "clientSecret": "GOCSPX-YOUR_CLIENT_SECRET",
    "authorizationServer": ["https://accounts.google.com"]
  }
}
```

This object is the equivalent of the console entry and goes in `managedMcpServers`.